An export from the billing system of a commercial-bakery planning tool lists customers as "Joe's (downtown)" and "Sunrise #2". The developer intends to use it to see which bakeries qualify for no-retention service.

For the zero data retention (ZDR) eligibility check on Claude Platform, that export needs work. The platform prepares a list of its end customers, meaning its own customers, with two details for each company: the legal name and the primary domain. Shop nicknames have to be replaced with legal names.

Each end customer that will be marked as eligible also needs a user profile, so the developer creates one for every bakery to be marked.

A further prerequisite depends on the routing design. A platform that separates traffic by workspace needs Legacy ZDR. A team that lacks it, or isn't sure, follows Anthropic's guidance titled "If you don't have Legacy ZDR".